A developer at a podcast studio has an afternoon set aside to connect a show-notes generator, running as an ECS task, to Claude using the task's AWS identity. Before starting, she wants to know what access to request so that she isn't blocked halfway.

The feature is Workload Identity Federation (WIF), where an AWS workload exchanges an AWS-signed OIDC token to authenticate to the Claude API. Setting it up requires the following:

- An AWS workload (EKS pod, ECS task, Lambda function, or EC2 instance) with an attached IAM role.
- The `aws` CLI or an AWS SDK available in that workload.
- Permission to create service accounts, federation issuers, and federation rules in the Claude Console for the Anthropic organization.

She therefore confirms that the task has an IAM role and that its image includes an AWS SDK, then checks that she holds the Console permission.